**Custom text right above the message box in Claude Desktop?**

*Want our own budget warning near where users type, not at the top of the window. LLM gateway deployment. Options?*

Set up a status line. It works through a program that you, the administrator, install on each user's device. Claude Desktop runs that program and displays the line it prints above the message box, so your program decides the wording, for instance a warning that the user is approaching the gateway's spend limit.

This differs from the `banner` configuration key, which shows a one-line notice across the top of the app window. Choose the status line when you want the text by the message box and can install a program on users' devices.